A 700-token prompt is too short to cache on Claude Opus 4.8, yet it can create a cache entry on Claude Fable 5.2 with no change to the calling code. Claude Opus 4.8 requires at least 1,024 tokens, while Claude Fable 5.2 accepts prompts of 512 tokens or more. Teams migrating Messages API code should look over prompts that sit between those two figures. The value that dropped is the prompt caching minimum, also called the minimum cacheable prompt length.